The operations manager at a small brokerage is writing an internal guide for agents and wants an exact inventory of what their assistant could call once it is linked to the account they use with their title company.

That account is Qualia Connect, where real estate agents, lenders and other parties to a closing work with their title company. The Qualia Connect plugin for Claude lists eleven tools in the Claude marketplace:

- ask_document_question
- draft_message
- get_current_user
- get_document
- get_order_details
- list_orders
- list_title_companies
- missing_functionality
- place_order
- send_message
- show_order_progress

He copies the names into the guide exactly. Since draft_message and send_message appear as separate tools, and place_order is also present, he adds a condition from the listing: messages and orders are shown to the user in full and are sent only after the user confirms.